Halfway through a setup call, a developer at an architecture firm discovers that he can't use the encryption key his team wanted for its drawing-specification assistant. He would like a checklist to run through before rescheduling.

Enterprise Frontier Safeguards (EFS, in beta) on Claude Models on Google Cloud (Anthropic managed) has three prerequisites:

- The role `roles/claude.admin` on the Google Cloud project whose organization will use EFS.
- Access to EFS for the organization. Getting access can change settings that can't be changed back, so he should read what it changes before accepting the terms.
- Customer-managed keys turned on for the organization, needed only when using the firm's own key.

The third item is what stopped him. He can get customer-managed keys turned on first, or go without his own key, in which case the workspace uses an Anthropic-managed key.